**Two dashboards: one by cost code, one by project. Simplest requests for each?**

Give each request a single group-by value. In the Usage and Cost Analytics API, `tags.claude_project[cost_code]` alone yields one total for each value of that project tag, and `claude_project_id` alone yields one total for each project. The cost code version in Python:

```python
import anthropic

client = anthropic.Anthropic()

rows = client.beta.organization.analytics.cost.list(
    starting_at="2026-11-01T00:00:00Z",
    ending_at="2026-12-01T00:00:00Z",
    group_by=["tags.claude_project[cost_code]"],
    limit=1000,
)
```

For the project dashboard, use `group_by=["claude_project_id"]`. Substitute your own tag key for `cost_code`, and leave `claude_project` unchanged. Each request can span up to 31 days. Both groupings are in beta and need a Claude Enterprise organization with access to project tags.